**`beta_claude_tag_slack_channel` and `beta_claude_tag_slack_workspace`**

`beta_claude_tag_slack_channel` and `beta_claude_tag_slack_workspace` are the schemas for channel and workspace objects in the Claude Tag API, a beta for Claude Enterprise organizations only. Both objects have the same fields: IDs, settings with their sources, and when the object was set up and last changed. They differ in two values. A channel's `type` is `slack_channel`, and its `slack` field holds Slack's own `workspace_id` and `channel_id`. A workspace's `type` is `slack_workspace`, and its `slack` field holds only `workspace_id`.